**Turn-scoped system messages on the Claude API**

A turn-scoped system message is an entry in the `messages` array that gives Claude an instruction lasting until the next user message. It has the role `system` and carries the field `clear_at` with the value `next_user_message`. In Python, an application appends one like this:

```python
messages.append(
    {
        "role": "system",
        "content": "The user hasn't heard from you in a while: "
                   "say in a few words what you're doing, then continue.",
        "clear_at": "next_user_message",
    }
)
```

Anthropic's Python example sends such messages through `client.beta.messages.create`, with `mid-conversation-system-clear-at-2026-08-21` among its betas.